**Questions and answers: remote MCP servers in Claude**

*What role does a remote MCP server play?*
The Model Context Protocol (MCP) is an open standard, created by Anthropic, for connecting AI applications to tools and data. A remote MCP server is hosted on the internet and added to Claude as a custom connector. It acts as an intermediary between Claude and an external application, so connect only to servers built and hosted by organizations and applications you trust.

*Does a connector always answer in text?*
No. Some connectors are interactive and display a live interface in the conversation. It shows up either as an inline card or in fullscreen view. Inline cards are compact components embedded in the chat for summaries, confirmations, or quick actions. Fullscreen view suits complex interactions like document editing or data visualizations, and the conversation composer stays available so you can continue chatting with Claude.

*Can advanced research use a server running on my laptop?*
Not at present. A server that runs on your own machine is a local MCP server, and advanced research in Claude is not currently able to invoke tools from local MCP servers.

*Where do I report a server that turns out to be malicious?*
Send the report to Anthropic's vulnerability disclosure program. For the Asset, choose https://github.com/modelcontextprotocol.